Each shipment at a customs-paperwork startup has different line items, so the code builds a fresh response schema on every call to the Claude API, with one field named after each product in the crate. It also adds or removes tools by destination. Nearly every request has an unexplained delay.

The app uses structured outputs, which enforce a schema on the model's response, and generating those schemas per request is a latency pitfall. A new or changed schema pays a one-time wait while it compiles, so a schema that differs each time pays that wait each time. A compiled schema also stays cached only for a while after its last use.

The remedy is to keep both the schemas and the tool set stable. Here that means one fixed schema that fits any shipment, with product names carried as values, and the same tools on every request.